**Worked example: auditing an older agent with Claude Code 2.1.335**

A developer maintains an agent whose harness code and prompts were written for older models. She opens the git repository in Claude Code 2.1.335, Anthropic's agentic coding tool, using fullscreen in a terminal outside VS Code, in a window 120 columns wide.

She begins with the command that this release added:

```
/claude-api harness-audit
```

It finds agent harness code written for older models and proposes fixes as a diff. The kinds of code that it covers are loop limits, sub-agents, context management, injected reminders and session-start code.

Next she turns to the prompts:

```
/claude-api prompt-audit
```

This command existed earlier and was improved in 2.1.335. It now flags broad ask-first rules, always-delegate instructions and "treat earlier answers as done" lines. It keeps stop-early guidance that the model needs.

When a reply or a tool row shows a file path, she clicks it. Click to view, also new in 2.1.335, shows the file beside the chat at the line named. Her setup meets every condition of the feature: fullscreen, outside VS Code, inside a git repository, and a window 110 columns or wider. Had she narrowed the window to 100 columns, or run the audits from VS Code, the conditions for click to view would not have been met.